**Our integration fetches skill versions from the Claude API using long numbers like 1759178010641129. A colleague insists versions are always addressed by version ID. Who's right?**

It depends on the headers you send. For the Get Skill Version endpoint, `GET /v1/skills/{skill_id}/versions/{version}`, a request carrying the `skills-2025-10-02` beta header identifies the version by its Unix epoch timestamp, and "1759178010641129" is an example of that form. So your colleague's "always" is too strong. Without the beta header, the `version` path parameter takes a version ID, or the literal `latest` for the skill's most recent version. Check whether your client sends `skills-2025-10-02`, and make the value in the URL match: a timestamp with that header, and a version ID or `latest` without it.